Karim built a study helper on top of a chat demo and already saves every chat to a database. He now wonders whether that is enough for a student to pick up a long back-and-forth with the agent after the server restarts overnight.

It is not enough by itself. His starting point, the Simple Chat App in anthropics/claude-agent-sdk-demos, uses the Claude Agent SDK, and the SDK maintains its own internal state for multi-turn conversations, meaning exchanges that run over several messages. For Agent Sessions to be persisted across server restarts, Karim has to persist and restore the SDK's conversation transcripts, and that internal state must be synced with his storage.

This work, called transcript syncing, is a production consideration of its own. It is listed separately from replacing the demo's in-memory `ChatStore` with a database, which is the step Karim has already finished.